`breakdown-to-next-report`, a skill in Anthropic's Claude for Manufacturing plugin, treats the diagnosis record and the downtime row from the MES (manufacturing execution system) as descriptions of the same stoppage. It matches them on asset plus start time: the same `asset_id`, and `started_at` within the same shift. The production report then carries one row for the stoppage, with the diagnosis fields attached to it. If no MES row matches, the output says so and the diagnosis record stands alone as the row.